Enterprise Frontier Safeguards, abbreviated EFS and currently in beta, applies Zero Data Retention (ZDR) to Claude's most capable models, of which Claude Fable 5.2 is one example. Only eligible organizations can use it. Under EFS, Anthropic keeps neither your prompts nor your responses. What gets written is Sealed Safety Data (prompts, responses, and model reasoning, encrypted in Anthropic's format), and it goes to storage that your organization owns. Choose EFS when you want these models and need that data to stay in your own cloud account.